A finance lead at a logistics company reviews the engineering department's tooling bill each month and finds it hard to forecast. She asks the admin who manages Claude Code whether anything can be fixed centrally so that the number moves around less.

The admin points her to an entry in the changelog on claude.com titled "Admins can now cap the effort level in Claude Code." It announces a new setting named `maxEffortLevel`, which puts an upper limit on the effort level that people using Claude Code can select. Anthropic's stated purpose for the setting matches her concern: admins can keep spend predictable by capping the effort level. To use it, the admin adds `maxEffortLevel` to the Claude Code settings, choosing either the top level of the settings or an individual model under `modelSettings`.